A game developer, Lorenzo, has written a shell script that finds asset files and saved it as `~/.claude/file-suggestion.sh`. He wants Claude Code to call it whenever he starts referencing a file in a prompt, and he needs the exact form of the configuration.

The Claude Code setting is `fileSuggestion`, and its value is an object with two fields. `type` is always `"command"`, and `command` is the shell command to run:

```json
{
  "fileSuggestion": {
    "type": "command",
    "command": "~/.claude/file-suggestion.sh"
  }
}
```

To try it, Lorenzo saves the settings file and types `@` followed by part of a path in the prompt. The suggestions he sees now come from his command's output instead of the built-in file suggestion. Under the status line and file suggestion gates, Claude Code skips his value without warning.